`! <command>`, entered in the dispatch input at the bottom of Claude Code agent view, runs a shell command as a background job. No Claude session is started for it. The job shows up in the list as a row, and you can attach to that row, watch the job, and detach again. Agent view is the screen opened with `claude agents` for managing background sessions, and it is in research preview.